**`cache_control` when the thread helper resends turns**

`cache_control` breakpoints get selective treatment in the SDK thread helper for Claude API message threads (beta, header `message-threads-2026-08-12`). Any time the helper sends earlier turns again, it omits the breakpoints on those turns. Examples are a replay, where the full conversation goes out in a new create request, and the first turn of a fork, which is a copy of the thread. Four things are sent exactly as you supplied them: your newest messages, `system`, `tools` and the top-level `cache_control`.